**`headersHelper` in the Claude Code configuration directory**

`headersHelper` names a command that generates headers for a Model Context Protocol (MCP) server as Claude Code connects. The command runs in your configuration directory when the server is at user scope, in managed MCP, from a claude.ai connector, or in an agent file from outside your project, which includes one from an `--add-dir` directory. The configuration directory is `~/.claude` unless you set `CLAUDE_CONFIG_DIR`. Before v2.1.238, Claude Code ran these helpers from the directory you started it in.